A board member at a mid-sized lender is skeptical of claims that AI pays for itself. She asks for one company that stated when it recovered its spending and where the money came from.

Olga Pirog, who leads the Data and AI transformation team at IG Group, gives both in Anthropic's case study on the company's use of Claude for Work: "We achieved full ROI within the first three months, through productivity improvements, speed-to-market gains, and agency cost reductions." ROI is return on investment, so full ROI means the spending was earned back. Pirog names three sources of return, which lets the board member see that savings on outside agencies were part of it alongside faster and more productive work. Pirog added that productivity increased by 100% in some use cases, a figure limited to those cases.